Support tickets at an email-newsletter builder are full of pasted markup, since customers send in the templates that broke. A developer testing the product's Claude-powered support agent picks fifty tickets and starts a quick script that drops each one into a web page for her lead to skim.

She should stop there. Inputs for an eval (a scored test of the app) that come from transcripts, tickets and logs are untrusted text. Interpolated into hand-written HTML, a `<script>` inside a ticket can run in the reviewer's browser.

The eval-building workflow for Claude apps (`/claude-api build-eval`) allows two safe options. One is markdown, with each ticket in a fenced block. The other applies when the cases are already in the eval's results row shape: run the report builder and hand over `report.html`. That builder escapes, sanitizes and sandboxes case text, and it is the one HTML surface for this content.